A jailbreak or vulnerability that has been resolved is still confidential, and sharing it outside the Program needs Anthropic's express consent. Express permission is likewise needed before revealing who the other participants are, anything about the models under test, details of the classifiers and safety mitigations, or the set of testing questions. All remaining Program information is treated the same way, except that participants can say the Program exists and that they were selected. These limits bind participants in Anthropic's Model Safety Bug Bounty Program.